A small studio runs a game-asset tagging agent under Docker Compose, and its agents carry signed tokens. The developer unpacks a new release into a fresh folder and notices that the signing key is still in the old one, along with a hand edit to the Compose file.

This setup is agent identity in self-hosted Claude Managed Agents on Docker Compose, and it adds work to every upgrade. The `agent-identity` directory holds the key that signs agent tokens, so it has to be copied to the new Compose directory with `cp -a`. Add `sudo` if root owns the directory.

```bash
sudo cp -a <old-compose-directory>/agent-identity <new-compose-directory>/
```

After copying, the developer repeats the earlier `volumes:` edit in the new `docker-compose.yml`, making the same change that was made in the old file.